**Limits on reading images in Claude Code**

*I pointed Claude Code at a 200MB scan and it wouldn't look at it. Then I tried feeding an image through a named pipe, and that failed too. What can't it open as an image?*

You hit both restrictions. Claude Code can't read a file larger than 128MB as an image, and it reports this with:

```text
File is too large to read as an image (the limit is 128MB)
```

It also can't read a pipe or a device as an image. In that case the message includes the path you gave:

```text
Cannot read this as an image: <path> is a pipe or a device
```

Your scan exceeds the 128MB limit, and the pipe is refused because of what it is.